**Matter type and Key facts in `matter.md`**

In the `matter.md` template of the ip-legal plugin's matter-workspace skill (Anthropic's claude-for-legal repository), the Matter type section holds one category with a one-line rationale:

```markdown
## Matter type

[trademark clearance | trademark enforcement | DMCA | patent FTO | patent infringement | IP clause review | OSS compliance | portfolio maintenance | other — with one-line rationale]
```

FTO stands for freedom to operate and OSS for open source software. The Key facts section runs 2–5 sentences and covers what the matter is about, who the stakeholders are, what is at stake, and what makes it different from the default posture.